Docker, a container registry, cosign at version 3 or newer, a selected certificate option, and the forward proxy's root certificate authority (CA) certificate from your network team: gather these if you build images so that a Claude Enterprise MCP tunnel works with TLS interception. When the forward proxy doesn't intercept TLS, the job has only three parts, which are setting the address, configuring the forward proxy, and continuing the deployment.